**Q: A shopper asks the commerce-agents shopping agent to add a size we carry but have sold out of. What should my backend do? I saw both `Unavailable` and `NotOffered` and can't tell them apart.**

A: Raise `Unavailable`. In Anthropic's commerce-agents repository, that exception covers an `add_to_cart` call naming a variant that exists but cannot be bought. Keep its message to ids only: what is out, and which sibling variants (other options of the same product family) are in stock. The executor relays that message, and nothing is written to the cart. The retail, travel and telecom examples all handle it this way.

`NotOffered` and the `enable_*` switches answer a different situation, namely things the store does not sell at all.